`desktop_bootstrap.serve` and `desktop_bootstrap.denied` are entries in the Claude apps gateway's audit log. The gateway records every request to `/user/bootstrap`, the endpoint where Claude Desktop fetches its configuration, under one of these two names. That endpoint needs Claude Code v2.1.203 or later on the gateway server, and it returns 404 unless the policy matching the user carries a `desktop` key.